**Status 400 codes beyond the file and `cmek_key_` errors**

Five specific error codes use HTTP 400 when a file download through the Claude API's beta Files API fails at `GET /v1/files/{file_id}/content`, the Download File endpoint. Three of them are `file_not_downloadable`, `cmek_key_disabled` and `cmek_key_network_blocked`. A client that matches on `error.details.error_code` in the response body needs two more values to cover the full 400 set: `organization_on_hold` and `claude_code_key_creator_not_member`.